**Why a bootstrap-delivered gateway identity provider waits for approval**

Gateway sign-in settings that Claude Desktop on 3P receives from a bootstrap server may not take effect until the user approves them. This happens because `inferenceGatewayOidc` requires consent. Approval is skipped when machine-scoped device management configured the bootstrap server's address, and administrators can override the default behavior with `trustBootstrapDelivery`. Three delivery routes never need the user's approval for `inferenceGatewayOidc`: an MDM profile, the local configuration file, and the Enterprise Admin Console. The key itself is deprecated in favor of `inferenceIdpOidc` but keeps working.